**Claude API IDs are the names agents use for models**

Claude API IDs, for example `claude-opus-5-6`, are how agents on a self-hosted Claude Managed Agents server name their models, whichever `inference.provider` is configured. The server turns the ID into the form that its provider expects. As a result, an agent definition needs no edit under any provider that serves the named model. One caveat applies: a model that is newer than your server's release might have to be added to the server's settings first.